On a staff member's first question about what the organization's AI rules allow, Claude responds by asking for the location of the policy. There are two ways to supply it: drop the file into the chat, or direct Claude to it with a connector. Claude retains this for later questions only when memory is on. The step is easiest when the signed policy already sits somewhere staff can open, like an intranet or a shared Drive folder. This first-use exchange belongs to the AI use policy lookup skill in the Claude for Nonprofits plugin, which verified nonprofits get by default and which needs Skills and Cowork enabled.